**The bill rises every time a paused answer continues**

To the reader, a 20,000-word guide from Claude looks like one reply, but the invoice may show several served requests behind it. Spending grows with each continuation and with each retry that the Claude API serves, whether your own loop sends them or the SDK resumes for you. Developers are therefore advised to decide on a limit for the whole turn and stop when it is reached. This per-turn budget is part of using Resumable Messages, the beta that continues paused responses with a resumption token.